Claim-chart analysis, context creation and document import are three functions that the detailed description of the DeepIP listing in the Claude marketplace declares unavailable on the connector. The same listing opens with a summary that does mention running DeepIP claim-chart workflows for signed-in users, so the two passages differ. On the nature of the tools the listing is explicit: every tool on the DeepIP connector for Claude is read-only retrieval.